Repeated calls to `POST /v1/organizations/spend_limit_increase_requests/{id}/deny` produce results that depend on the request's status. This Spend Limits API endpoint, available to Claude Enterprise organizations only, declines a member's `pending` request for a higher spend limit. When the request is already `denied`, the endpoint returns HTTP 200 with the existing resource, so a retry is harmless. When the request is already `approved`, the endpoint rejects the call, and automation can read that as a conflicting decision. An Enterprise Admin API key with the `write:spend_limits` scope is required.